**Is the work gone when Claude stops partway in Slack?**

Usually nothing is lost when Claude halts in the middle of a task in Slack, and the task resumes in the thread where it was running. One kind of stop can cost work: when Claude gets disconnected, anything that lived only on the machine running that session may be gone. This split between recoverable stops and disconnects applies to the messages Claude Tag posts after a session has started and then stopped partway.